**Is Claude Platform OAuth stable enough to build our billing on?**

My lead wants to know what we're signing up for before we add Linked billing, so customers' Claude organizations pay for their own API requests. Is the interface frozen?

**Answer:** It isn't frozen. Linked billing is built on Claude Platform OAuth, which Anthropic classifies as a Beta Service, meaning prerelease software. It's provided under your agreement with Anthropic, for example the [Commercial Terms of Service](https://www.anthropic.com/legal/commercial-terms), together with the [Service Specific Terms](https://www.anthropic.com/legal/service-specific-terms). While the beta lasts, endpoints, parameters and behavior can all change. Anthropic also warns that it might not be suitable for production use, which is the point to put in front of your lead.